**Telling Claude's Delete File endpoint which file to remove**

*Q: I'm new to the Claude API and I'm writing a cleanup script. I figured I'd send the file's name in a JSON body to the delete call. Is that how I point it at the right file?*

A: No. The Claude API's Delete File endpoint identifies the file by its ID, and the ID goes in the URL. The route is `DELETE /v1/files/{file_id}`, and `file_id` is its one path parameter, meaning a value that you write into the path itself. It is a string that holds the ID of the file to delete. For a file whose ID is `file_011CNha8iCJcU1wXNR6q4V8w`, the request is:

```
DELETE /v1/files/file_011CNha8iCJcU1wXNR6q4V8w
```

Your script therefore needs each file's ID rather than its name.